# When thinking blocks survive: Claude Fable 5.2, Claude Mythos 5.2 and the Opus models

A thinking block holds the reasoning that a Claude model produced on a turn, and Messages API clients send it back on later turns. Whether it remains usable depends on the model that receives it, the account that sends it, and the history that precedes it.

**The receiving model.** Compatibility runs one way, and the direction differs between the two Opus versions.

| Conversation moves | Earlier reasoning |
|---|---|
| Claude Opus 5.5 to Claude Fable 5.2 | Kept |
| Claude Fable 5.2 to Claude Opus 5.5 | Dropped |
| Claude Opus 5.6 to Claude Fable 5.2 | Dropped, with no error |
| Claude Fable 5.2 to Claude Opus 5.6 | Kept |

On a move from Claude Fable 5.2 to Claude Opus 5.5, text and tool calls carry over. The API strips the thinking blocks before the model sees them and doesn't bill for them, and the request goes through. The first turn afterward is slower and more expensive. A Claude Opus 5.6 conversation that depends on what it has already reasoned through should be completed on Claude Opus 5.6.

**The sending account.** Claude Mythos 5.2 thinking blocks that came from another account are dropped by the API. A stored conversation therefore has to be replayed through its originating account or an account linked to that one.

**The preceding history.** Every Claude Fable 5.2 request undergoes a prefix check. It fails when a client alters `system`, `tools` or earlier messages partway through a conversation and then returns thinking blocks. This case differs from the others in how it surfaces: model and account mismatches remove blocks, while a failed prefix check rejects the request with a 400 error.